**There's an odd beetle in my garden and I'd love to see pictures to compare it against. Can Claude do that, and what else are its web pictures good for?**

Yes, with web search enabled, Claude can help identify a plant, insect or object by searching for visual matches and displaying the images in your conversation. Image results are included in web search, so there is nothing extra to turn on.

You can also ask Claude to:

- Show what a recipe looks like before you start cooking
- Find photos of a product you're considering
- Compare what similar items look like side by side

Each image has a source link to the original page, where you can find more details.